Before a database cleanup agent runs a risky step, an operations engineer wants to say yes or no. He has tried typing "don't do that" as an ordinary chat message.

Managed Agents sessions on Amazon Bedrock (beta) have a dedicated event for this decision. A `user.tool_confirmation` event approves or denies a pending tool execution. Its `result` is `allow` or `deny`, and an optional `deny_message` gives context for a denial. Its `tool_use_id` is the id of the event being answered, which is an `agent.tool_use`, `agent.mcp_tool_use` or `agent.custom_tool_use` event whose `evaluated_permission` is `ask`. The List Events endpoint shows a denial like this:

```json
{
  "type": "user.tool_confirmation",
  "id": "sevt_01ZyXwVuTsRqPnMkJhGfEdCb",
  "result": "deny",
  "deny_message": "Keep the orders table.",
  "sent_by": null,
  "tool_use_id": "sevt_01AbCdEfGhJkMnPqRsTuVwXy"
}
```